**Q: How would a reviewer trace where the numbers in a Claude for Financial Advisors drift report came from?**

Read the Data Note. In the drift-analysis template of the portfolio-rebalance-review skill, it lists the systems read and the as-of date each one states. It gives the household total and says whether every account and asset-class subtotal ties to it, or which ones do not and by how much. It also says whether the view is with or without fund lookthrough and what that changes, or "not applicable".

Other lines appear only where they apply: the saved portfolio the analytics read (name and date), any position proxied or left out at the advisor's direction, named with its value, and any earlier figure this pass superseded, with the reason.